A developer looking for lessons on Model Context Protocol (MCP) messages and transports will find five of them in a row on Claude Academy: "JSON message types", "The STDIO transport", "The StreamableHTTP transport", "StreamableHTTP in depth", and finally "State and the StreamableHTTP transport". These lessons are grouped under the heading "Transports and communication", the second of three sections in the course called "Model Context Protocol: Advanced Topics".